`speed: "fast"` opts a Claude API request into fast mode, and its outcome depends on the model. On a supported model such as Claude Opus 5.5, a request that runs at fast speed comes back with `usage.speed` set to `"fast"`. A model without fast mode support returns an error. Claude Opus 4.6 is an exception: with the `fast-mode-2026-02-01` beta header, it runs the request at standard speed, except on Claude Models on Google Cloud (Anthropic managed), where a `400` error results.